Dana uses a screen reader and wants Claude Code's screen reader option to take effect. She had written it into a settings file, and after an update she needs to know which settings locations still count.

The option comes in two forms: the `axScreenReader` setting, and the `CLAUDE_AX_SCREEN_READER` variable placed in a settings `env` block. According to the changelog entry for Claude Code 2.1.307, both were changed to apply only from three places:

- user settings
- managed settings
- settings passed with `--settings`

The entry appears under 2.1.307 but states that the change has held since 2.1.305. If Dana's value sits in any other settings file, she moves it to her user settings, has it placed in managed settings, or supplies it through `--settings`.